Four tools make up the tool list of a Claude marketplace connector that gives access to the Open Targets Platform, a resource for drug target discovery and prioritisation. Two of them are named as queries, `query_open_targets_graphql` and `batch_query_open_targets_graphql`. The remaining two are `search_entities` and `get_open_targets_graphql_schema`. The connector that exposes this set of tools to Claude is listed under the name Open Targets.